# Design note: organizing Claude Code subagent files in a monorepo

This note settles how we arrange our subagent definitions, the Markdown files that each describe a specialized assistant for Claude Code.

**Subfolders by purpose.** Claude Code reads `.claude/agents/` and `~/.claude/agents/` recursively, so we group files under folders like `agents/review/` and `agents/research/`. The folders are for human readers only. A subagent is identified and invoked by its `name` frontmatter field, and the path plays no part.

**One name, one file.** Since folders don't separate names, `name` values must stay unique across subfolders. Should two files under the same `.claude/agents/` directory declare one name, only one of them loads. The `/doctor` setup checkup flags files in the same directory that share a name and suggests renaming or removing the extras.

**Deliberate overrides per package.** Project subagents are discovered upward from the current working directory, through every `.claude/agents/` as far as the repository root. If a package's own `.claude/agents/` reuses a `name` from the root directory, Claude Code picks the definition closest to the working directory. Someone working inside that package gets the package's version.

**Borrowing from another checkout.** A directory added with `--add-dir` or `/add-dir` contributes its `.claude/agents/` folder alongside our project subagents. People who want the same subagents in several projects without `--add-dir` should use `~/.claude/agents/` or a plugin.

**If we package these as a plugin.** Plugin `agents/` directories are scanned recursively too, but there the subfolder matters because it becomes part of the scoped identifier. In a plugin called `my-plugin`, the file `agents/review/security.md` registers as `my-plugin:review:security`. We should fix the folder layout before publishing, as the identifiers depend on it.